Seeing a Safety Case marked `closed` raises a second question: did Anthropic get what your team sent? In Enterprise Frontier Safeguards (beta), where a Safety Case asks you to investigate a set of messages, the rewritten file in the Case bucket can answer in two ways. A reason with the type `responded` means yes. A `null` reason settles nothing, because it can show up even when Anthropic holds your response. Both outcomes are found in `status.reason`, the field to read after `status.type`.